Finding out which transactions make up a reported figure is a capability that Cube claims for its Claude integration: a user can start at any number and drill down to the underlying transactions. The claim appears in the Cube Software listing in the Claude marketplace. It applies to the Cube MCP server, whose tool list includes `get_drilldown_data`.